**`!fork` in Claude Tag**

`!fork` is a command in Claude Tag (Claude in Slack) that continues a thread's conversation in a new Slack thread. Like other Claude Tag commands, it is a bang-prefixed word sent right after an @-mention of Claude. It has two requirements for where it is sent: the message must be inside a thread that Claude is already part of, and that thread must be in a public channel. A prompt follows the command word.

```text
@Claude !fork <prompt>
```